New statuses and product surfaces can ship after a Claude Enterprise integration with the Compliance API remote session endpoints has been written. Code that knows only today's values, such as `archived` for `status` or `claude_tag` for `product_surface`, may then meet a string it has never seen, or an extra field. The recommended response is to let unknown values in those two fields pass through and to disregard unexpected fields. That approach is what makes a handler forward-compatible.